Claude for small business is set up in three steps. First, the owner connects tools: CRM, accounting, email and payments each link in one click, and it is fine to start with one and add the rest later. Second, the owner installs the Small Business plugin, picks what Claude handles, and sets when each workflow runs, such as every Monday, at month-end, or when a new lead comes in. Third, the owner approves what matters. Claude shows its plan before it acts, and the owner decides how often it asks for approval.